The lawyer version of the privilege inheritance block in the cease-desist skill of Anthropic's claude-for-legal ip-legal plugin applies when the user's role is lawyer or legal professional. It marks the triage memo on an incoming cease-and-desist letter as attorney-client and/or work-product material. The memo is not to be forwarded, attached to an insurance tender without scrubbing, or shared with the counterparty. It is to be stored with privileged matter material and marked per house privilege conventions.